The **Claude** button is the ribbon entry point for Claude for Microsoft 365 in Claude for Government, where the add-in is in early access. Once the deployment reaches a user, the button appears on the **Home** tab in Excel, Word, and PowerPoint. Selecting it opens the Claude pane, which shows a **Log in** button. Office's add-ins window also lists the add-in under **Admin Managed**.